**Reserving publish, default, and delete in standalone Claude Design**

An Enterprise organization using the standalone Claude Design app can keep organization-wide publishing, the choice of default, and permanent deletion of design systems in a few hands. It does so by giving those people a custom role with the Claude Design Admin permission at "Can manage." The reach stops at that app: for a design system created in Claude Artifacts, holding this permission doesn't allow sharing it, making it the default, or deleting it.